Watching the address bar during a Claude account login, the lead of a construction-bidding platform sees a long query string: client ID, redirect URI, scopes, `state`, `nonce` and a code challenge. He would prefer that these values not travel through the browser, and a teammate starts sketching a custom scheme to hide them.

Sign in with Claude already has an option for this case, the pushed authorization request. It changes the first step of the flow, the one where the user is sent to Claude to sign in, and keeps the authorization URL's values out of the browser. The cost is one added request from the platform's back end.

It is a variation to choose when that goal matters; the ordinary flow puts the values in the query string of `https://auth.claude.com/oauth/authorize`. Sign in with Claude is a Beta Service, so endpoints, parameters and behavior can change.